Archie is the general-purpose AI agent that OffDeal, an AI-native investment bank for founder-led businesses, built on the Claude Agent SDK. According to Anthropic's case study of OffDeal, Archie can rapidly prepare materials and generate analysis for the firm's bankers. With that support, each OffDeal banker manages five to eight concurrent deals and meets two to three new potential clients per day.